A build engineer on Windows let Claude work unattended in the Code tab, but each run stalled when the output folder had to be emptied. Claude refused the command, and he cleared the folder himself.

For third-party (3P) deployments, Claude Desktop v20.3155.1 (2026-12-24) improved Auto mode in the Code tab on Windows. Its safety check began to decide on deletes in Git Bash that don't spell out what they remove, such as:

```bash
cd out && rm -rf *
```

Claude used to refuse such deletes outright. After the update, the safety check makes the decision, which is not a promise that every such delete goes through. Claude still refuses them where a deny or ask rule covers files or Bash commands, so the engineer checked his rules when a refusal came again.